### `deferredBuiltinTools`, `systemTools` and `systemPromptSections` (TypeScript Agent SDK)

`deferredBuiltinTools`, `systemTools` and `systemPromptSections` are declared as optional fields in `SDKControlGetContextUsageResponse`, the return type of `getContextUsage()` in the TypeScript Agent SDK. All three are absent from the response that the method actually returns, even though the type defines their shapes.

```typescript
deferredBuiltinTools?: { name: string; tokens: number; isLoaded: boolean }[];
systemTools?: { name: string; tokens: number }[];
systemPromptSections?: { name: string; tokens: number }[];
```